**`period_days` and `used_default` in Claude Code's `retention_sweep` event**

`period_days` and `used_default` are attributes of `retention_sweep`, the OpenTelemetry event that reports on Claude Code's sweep of local data past the retention period. They show whether a machine applies the `cleanupPeriodDays` value from managed settings. It doesn't when `used_default` is `"true"`, or when `period_days` differs from the managed value. Claude Code sends `period_days` and the event's counters as strings, so cast them to numbers before comparing them.